An application built on Claude Managed Agents receives events from its sessions, and it may want to single out those about dynamic workflow runs, the background runs in which an agent directs many agents in phases. The event name makes this possible. Events on that subject share a naming form that begins with `workflow_run` and a dot, written as the pattern `workflow_run.*`.